A recycling company imports labels for its Claude projects from a hand-edited file, where one row names the label "Facility" and another has a garbled entry. Both rows are rejected, and the developer wants to know whether the name or the content is at fault.

Claude Platform's Admin API for project tags (beta, header `ce-project-tags-2026-10-09`) reports these as separate `400` errors in `error.details.error_code`.

`unknown_tag_key` concerns the name. Each name in `tags` has to be one of the organization's tag keys. List the tag keys through the Admin API and copy the `key` field exactly rather than trusting the file.

`invalid_tag_value` concerns the content. The value breaks one of the rules for tag values, so it has to be replaced with one that follows them.

Neither error says which tag in the request caused it.